`scope_basis: lot` appears in the sample nonconformance report (NCR) in the claude-for-manufacturing plugin's NCR contract, in anthropics/claude-plugins-official. It sets the suspect quantity to the whole lot rather than the few parts found. The made-up record gives its reasoning alongside the numbers:

```yaml
qty_found: 3
qty_suspect: 480
scope_basis: lot
scope_reasoning: "All 480 parts on WO-88201 were machined from LOT-77219 on one setup with no intervening tool change, so the whole lot is suspect until sampled. The 3 found were a first-article recheck, not a full inspection."
```